A housing-policy researcher who already drafts her reports with Claude wants to see how American courts have ruled on a landlord-tenant question. She would like Claude to work from actual court records instead of having her copy rulings into the conversation one at a time.

The CourtListener plugin in the Claude marketplace fits this need. It connects Claude to CourtListener, the legal research platform of the Free Law Project, and its listing sums up the purpose in one line: "Legal research across millions of court records." Because the connection runs to the platform itself, her research can draw on those records. To set it up, she opens the listing at https://claude.com/marketplace/plugins/courtlistener and selects "Add to Claude," which opens in a new tab.